Imagine one codebase that sends the same computer use requests to Claude Fable 5.2 through several clouds, each still declaring the older tool `computer_20251124`. The requests sent through the Claude API, Claude Platform on AWS, Google Cloud and Microsoft Foundry come back as 400 errors, and those deployments have to switch to the toolset `computer_toolset_20260801`. One deployment sees no such rejection of the old tool. That platform, the only one where Claude Fable 5.2 still tolerates `computer_20251124`, is Amazon Bedrock.